**Forgot to fill in `Model` in my Go code, and the logged request body has no model key whatsoever. Shouldn't it at least be an empty string?**

Not for that kind of field. `Model` is a string enum, and in Anthropic Go SDK request structs, string enums share a rule with maps, slices and every struct except `time.Time`: they are tagged `omitzero`, so a zero value is skipped during serialization. Being required makes no difference for these types. Plain required primitives behave the opposite way and send their zero value. The SDK won't flag a missing required body or query field either, so set it yourself:

```go
params := anthropic.MessageNewParams{
	Model:     anthropic.ModelClaudeOpus5_6,
	MaxTokens: 1024,
	Messages: []anthropic.MessageParam{
		anthropic.NewUserMessage(anthropic.NewTextBlock("hello")),
	},
}
```